**Somebody on my team swears that tool use is banned in Claude's batch endpoint. True or not?**

Mostly not true. Requests sent through the Message Batches API (`POST /v1/messages/batches`) support most Messages API features, including tools, vision and caching. Your teammate may be thinking of the narrower exception, which is async tools. A batch request can't use the wait tool, and it can't put `status` on a `tool_result`. So check your requests for those two things specifically: if neither appears, your tool use doesn't run into this restriction. Separately from tools, a batch request also can't set `stream`, `speed`, `fallbacks` or `max_tokens: 0`, so look for those in the same pass.